A project-management app lets team leads describe a task, such as migrating a database, and shows them a plan from Claude Sonnet 5.6. The leads complain that the durations don't match how long their own engineers would take. The developer considers adjusting every estimate by a fixed factor.

The mismatch comes from an assumption about who is working. When Claude Sonnet 5.6 is given a task, its time estimates usually suppose that the model will do the work itself. The fix belongs in the prompt and has two parts: ask for a timeline explicitly if the product needs one, and state who will carry out the work. For example:

```text
Plan this database migration and include a timeline.
Two engineers on our team will do the work.
```

This check is part of reviewing prompts written for another model when migrating to Claude Sonnet 5.6.